Fillable PDFs, Word documents, PowerPoint presentations, and Excel spreadsheets with formulas are all formats that Claude can both read and generate through the Claude API. That ability comes from skills that Anthropic itself created. For use cases of their own, developers can write custom ones. Both kinds belong to Agent Skills, Anthropic's folders of instructions, scripts, and resources for Claude.